# Troubleshooting: header assertions fail after installing `anthropic` 2.0.0 for Python

**Symptom.** A Python test suite stubs the HTTP layer and asserts that each request carries `X-Api-Key`. After the upgrade to `anthropic` 2.0.0, the first Python release for Claude API version `2026-10-21`, some assertions fail and others still pass.

**Cause.** The result depends on the client class under test:

| Client | Key header in 2.0.0 | Changed? |
|---|---|---|
| `Anthropic`, `AsyncAnthropic` | `Authorization: Bearer` | Yes |
| `AnthropicAWS` (`api_key` or `ANTHROPIC_AWS_API_KEY`) | `Authorization: Bearer` | Yes |
| `AnthropicFoundry` | `x-api-key` | No |
| `AnthropicBedrockMantle` | Bearer token | No, it already sent one |

**Usual fix.** Update the stubs for `Anthropic`, `AsyncAnthropic` and `AnthropicAWS` to expect `Authorization`, and leave the Foundry and Bedrock Mantle tests as they are. A failing stub also hints at production code with the same assumption. Middleware, log filters, and any proxy or gateway that reads or sets `X-Api-Key` have to move to `Authorization` too.

**Fix when a gateway still reads `X-Api-Key`.** Give the HTTP client an `auth` function that relocates the key. The function runs for each request that the client sends, retries included.

```python
import httpx2
from anthropic import AsyncAnthropic, DefaultAsyncHttpxClient


def send_x_api_key(request: httpx2.Request) -> httpx2.Request:
    if request.headers.get("Authorization") == f"Bearer {api_key}":
        del request.headers["Authorization"]
        request.headers["X-Api-Key"] = api_key
    return request


client = AsyncAnthropic(
    api_key=api_key,
    http_client=DefaultAsyncHttpxClient(auth=send_x_api_key),
)
```

The synchronous client uses the identical function, written as `Anthropic(api_key=api_key, http_client=DefaultHttpxClient(auth=send_x_api_key))`.